Market opportunity, competitive position and margin expansion each get one chart on pages 3-5 of an initiation report drafted with Anthropic's initiating-coverage skill. A stacked area chart handles total addressable market (TAM) growth and opportunity, a 2×2 matrix with bubbles handles competitive positioning, and a waterfall or line chart handles the margin expansion pathway. The skill's report template, in the equity-research plugin of anthropics/financial-services, numbers them charts 4 to 6 and files them under Investment Thesis & Risks.